**Q: My plan is for each MCP tool to hand back everything the API returns and to write long, exhaustive tool descriptions. More information helps the agent, right?**

The mcp-builder skill in Anthropic's anthropics/skills repository advises differently. Under the heading "Context Management", this guide to building MCP (Model Context Protocol) servers says that agents benefit from concise tool descriptions and from the ability to filter and paginate results. It tells builders to design tools that return focused, relevant data.

The skill also notes that some clients support code execution, which can help agents filter and process data efficiently. That remark applies to some clients only, while the advice on concise descriptions, filtering, pagination and focused results is given for tool design generally.